**Check, renew if needed, apply: the in-cluster fix without setup**

Three actions deploy a corrected domain or ID on a Kubernetes install of a Claude Enterprise MCP tunnel that runs on a server certificate you supplied. Compare the certificate with the correct domain first. Renew it for that domain only when a check fails. Finish by applying the change in the cluster. The setup component plays no part in any of this. You never need to wonder whether this path fits an install created with `kubectl apply`, because such installs always have their own server certificate.